Ravi is writing streaming code for anthropic-sdk-typescript and reaches the last branch of his logic: what to do with a kind of data he has never seen. Throwing an error seems like the tidy choice.

The repository's CLAUDE.md rules it out. SDK code must never fail on data its version doesn't recognize, because the API adds enum members, union variants, and fields, and a new one has to flow through the user's process. Contributors handle the cases they know and pass the rest through untouched. This matters above all in streaming and middleware code, where a failure tears down the caller's response. Ravi makes his final branch forward the unknown data unchanged.

CLAUDE.md names one exception. A permission or security decision treats an unrecognized value as a denial, so code that decides whether something is allowed refuses a value it doesn't know.